**Worked example: a find-or-create process for a Claude Code plugin agent**

Suppose a plugin named `api` has an MCP (Model Context Protocol) server named `server`, and its author wants an agent that finds an item or creates it. The tool-usage reference in the plugin-dev toolkit's mcp-integration skill (anthropics/claude-plugins-official) supplies each piece.

*Reading the names.* Plugin tool names place a single underscore between plugin and server and a double underscore before the tool. The reference shows this with `mcp__plugin_myplug_database__query` (plugin `myplug`, server `database`) and `mcp__plugin_asana_asana__asana_create_task` (the Asana plugin, server `asana`). By the same rule, this plugin's search tool is `mcp__plugin_api_server__search`.

*Granting access.* Nothing has to be pre-allowed. The reference says agents have broader access than commands: they use MCP tools autonomously, without a pre-allowed list, and can use any tool Claude determines is necessary. The author should still document the tools the agent typically uses, which here are the search, create and metadata tools.

*Ordering the calls.* The sequential tools pattern chains several calls:

```markdown
Steps:
1. Search for existing items: mcp__plugin_api_server__search
2. If not found, create new: mcp__plugin_api_server__create
3. Add metadata: mcp__plugin_api_server__update_metadata
4. Return final item ID
```

Step 2 is conditional, so a new item is created only when the search finds nothing. The process ends by returning the item's ID.

*Handling failure.* Suppose the search hits a rate limit or a network error. The reference's error handling pattern waits and retries, stopping at 3 attempts. If the call keeps failing, the user is informed and is given the suggestion to check the configuration. Once a call succeeds, its data is processed.